**Telling labeled files from unlabeled files**

A rule that picks out files with Microsoft Purview sensitivity labels through the Claude Compliance API goes wrong if it checks `type` alone, because an unlabeled file can also report `found`. The rule has to examine the entries in `labels`. Exactly one combination shows that a file had no label at upload: `type` equal to `found` with `labels` empty. Both values belong to `purview_sensitivity_labels` in the response of Get file metadata, `GET /v1/compliance/apps/chats/files/{claude_file_id}`.